Someone on the operations team has to phone suppliers about late deliveries and needs a list of which orders should have arrived by now. In StockPilot, the Code with Claude 2026 inventory workshop in Anthropic's anthropics/cwc-workshops repository, the `weekly-report` skill produces it through the aging-PO check, where PO means purchase order.

For each open PO, the check compares the days since it was placed with the supplier's `lead_time_days`. Any PO where elapsed time exceeds the lead time is listed as aging, together with the supplier and the days overdue, so that ops can follow up. As an illustration, an order placed 12 days ago with a supplier whose lead time is 10 days is aging and 2 days overdue. The check is done for the weekly report only.